**`automatic` as the reset value for a Claude Tag reply mode**

`automatic` is the reply mode in which Claude reads a Slack channel and replies when it can help. In the Claude Tag API (beta, Claude Enterprise organizations only), storing it is how you restore Claude's default behavior:

```json
{"type": "automatic"}
```

Clearing is not an option, because `null` sent as `reply_mode` to a channel that stores a mode returns `400`. The same `null` sent to a workspace, or to a channel with no stored mode, makes no change.